The plugin test suite works on a build engineer's laptop, but in CI the job fails with exit code 1 before any case runs. The runner uses a fresh checkout, and nobody is there to answer a question.

Claude Code's `claude plugin eval` (v2.1.269 or later) shows a first-run trust prompt when it doesn't already trust the directory. A CI job whose checkout directory isn't trusted needs that prompt, and a run that has no way to ask is refused with exit 1. The `--trust-plugin` flag, off by default, skips the prompt, so the job is neither refused by it nor left waiting at it:

```bash
claude plugin eval . --trust-plugin
```

The flag is meant only for a plugin whose code and eval suite the engineer would run himself.